**The aims and design of a prompting course**

Anthropic's Prompt Engineering Interactive Tutorial, kept in the GitHub repository anthropics/prompt-eng-interactive-tutorial, is a course on writing prompts for Claude. Anthropic has stopped maintaining it, since it was written for models that have been retired. Its declared intention is to take a learner step by step to a comprehensive understanding of how optimal prompts are engineered within Claude.

The README turns that intention into four outcomes. A person who finishes the course should have mastered the basic structure of a good prompt. That person should also recognize common failure modes and know the "80/20" techniques for addressing them, should understand where Claude is strong and where it is weak, and should be able to build strong prompts from scratch for common use cases.

Practice shapes the design, and the README says that the course offers many chances to write and troubleshoot prompts oneself. There are 9 chapters, and every one pairs a lesson with a set of exercises. An appendix of more advanced methods follows them. The chapters are intended to be taken in order, and the entry point is `01_Basic Prompt Structure`.

At the bottom of each lesson sits an area called the "Example Playground." In it a learner is free to alter the lesson's examples and observe how a changed prompt changes Claude's response. The course also supplies an answer key, published as a Google spreadsheet.